Nothing but a single-use code may pass from your login page to an app that opened it and awaits a Sign in with Claude (beta) result. Deliver it solely by redirect to a registered URI received on the device, matched exactly; a local URI's port is the one exception. An HTTPS URI that lands in a browser needs its server to drop the code and redirect to an error page. The app, having supplied `state` and a code challenge, verifies `state` and redeems the code using its verifier. Your page thus acts as the app's OAuth server under RFC 8252.